**Saw Go code calling Claude that throws away the returned message with `_` and still ends up with data. How is that working?**

That code uses structured outputs with a struct as the schema, a beta capability of the Claude Go SDK. It passes a pointer to a variable in `Schema`. The SDK generates and transforms a JSON schema from the struct, which carries `json` tags, then unmarshals Claude's response into that same variable.

```go
type Order struct {
	Item string `json:"item"`
	Gift bool   `json:"gift"`
}

client := anthropic.NewClient()

var order Order
_, err := client.Beta.Messages.New(context.Background(), anthropic.BetaMessageNewParams{
	Model:     anthropic.ModelClaudeOpus5_6,
	MaxTokens: 1024,
	Messages: []anthropic.BetaMessageParam{
		anthropic.NewBetaUserMessage(anthropic.NewBetaTextBlock(
			"Extract the order: one desk lamp, gift-wrapped please.",
		)),
	},
	OutputConfig: anthropic.BetaOutputConfigParam{
		Format: anthropic.BetaJSONOutputFormatParam{Schema: &order},
	},
})
if err != nil {
	panic(err)
}
```

After the error check, `order` holds the result. Because the feature is in beta, the call is `client.Beta.Messages.New`.